**Does opening a stream count against the create limit in Claude Managed Agents?**

*I assumed that opening a session's event stream "creates" a connection, so I've been budgeting those calls against the 300 per minute cap. Is that right?*

That assumption is mistaken. Claude Managed Agents, which is in beta under the header `managed-agents-2026-04-01`, classes stream requests as read operations, alongside retrieve and list. Read endpoints are limited to 1,200 requests per minute for each organization. The 300 requests per minute figure belongs to create endpoints, such as those that make agents, sessions, and environments. Move your stream requests into the read column of your estimate, then total them with your retrieve and list calls. A dashboard that lists sessions, retrieves their details, and opens their streams uses the 1,200 per minute read limit for all three.